**Q: Thin research results in `/product-legal:launch-review`. What choices do I get?**

Four. The launch-review skill, part of the product-legal plugin in Anthropic's claude-for-legal repository, tells Claude to state how many results came back and from which tool, and to note that coverage appears thin for the regime or topic. Claude then offers these options:

1. Broaden the search query.
2. Try a different research tool.
3. Search the web, with results tagged `[web search — verify]` and checked against the issuing authority before anyone relies on them.
4. Flag the point as unverified and stop.

Claude asks which option you want. Under the skill, a lawyer decides whether to accept lower-confidence sources.